An advisor who keeps a tidy library on the analytics platform is tempted to see today's holdings beside the drafted ones, but wants to know what that leaves behind. In the portfolio-rebalance-review skill of Anthropic's Claude for Financial Advisors plugin, the offer to compare current against proposed in Advisor Center must disclose the save. Its wording is: "compare today's book against the proposed one in [platform], which saves the proposed book to your library there as "[name]" (I can't delete it afterwards)". Accepting runs Step 4b, the performance comparison. That step reads saved portfolios, so the proposed book has to exist as a portfolio of its own. Because the offer states the save, accepting it counts as the advisor's agreement, and Claude is told not to ask again.